**`api://<APP_ID>/.default` scope**

The scope `api://<APP_ID>/.default` asks Microsoft Entra for a token addressed to the Claude API audience. `<APP_ID>` is the client ID of the app registration representing that audience. In an Azure Kubernetes Service (AKS) pod a second client ID is present, `AZURE_CLIENT_ID`, which the `azure-workload-identity` webhook injects. It belongs to the managed identity and identifies the caller, so it never goes in the scope, and `<APP_ID>` never replaces it. The Python form fields keep them apart:

```python
"client_id": os.environ["AZURE_CLIENT_ID"],
"scope": "api://<APP_ID>/.default",
```